A 400 error after editing a workload identity federation rule in the Claude API can mean that the request pointed at something your organization does not contain. Service accounts and workspaces named in the update have to exist in the same organization as the caller. Check IDs such as the one sent in `workspace_id` before retrying. This validation is part of the beta Update Federation Rule endpoint.